A sync of Claude Tag settings from version control makes Slack channels match a stored configuration. It uses the Claude Tag API (beta, Claude Enterprise organizations only) in three steps:

1. Key the configuration by Slack's own IDs, find each channel by them, and set up any that's missing.
2. Compare each returned channel's stored values with the configuration.
3. Send the settings that differ, and clear the ones that the configuration doesn't declare.

Step 3 has exceptions for the reply mode and restricted runner pools.